# "More models" in Claude Code's `/model` picker

"More models" is a row in Claude Code's `/model` picker that was reworked in version 2.1.321 on November 9, 2026. It became an unnumbered row placed below every other row. Older models open underneath it, and opening them does not renumber the rest of the picker.